"Thinking is disabled" and "enable thinking" are two phrases in Claude API effort errors, including the 400 messages about effort being too high and about effort that cannot change. The first phrase is broader than the `"disabled"` type: it also describes `"between_tools"`, the value that turns thinking off on Claude Sonnet 5.5. The second phrase points to adaptive thinking. A request enables it by dropping the `thinking` field or by sending this:

```json
{
  "thinking": {"type": "adaptive"}
}
```